A district curriculum specialist wants teacher-facing plans short enough to read before class. Looking at how Claude handles a draft that runs long, she asks what gets trimmed first and what stays no matter what.

The math reference of the `k12-lesson-differentiation` skill in anthropics/k12-teacher-skills caps the teacher plan document (`id: teacher_plan`) at 3 pages, which in practice means a budget of about 1,200 words rendered. When a plan runs over, Claude is told to tighten the tier sections and the overview before touching the closers, which are Flexible Grouping, Why this works, and Next Steps.

Two parts are protected outright. "Why this works (1)" and "Why this works (2)", each pairing a specific tier design choice with its reasoning, are required and cannot be dropped to meet the budget. Tier section prose is cut first instead.